A platform engineer, Amara, plans to host the web page and the server of the copilot-kit-ag-ui demo from Anthropic's claude-quickstarts repository at different addresses. She wants to check that browsers on her site are permitted to call the server and that other sites are not granted that permission.

This is CORS, the browser's rules for cross-origin requests, and the demo's `verify` skill describes the probe. Amara sets the `ALLOWED_ORIGINS` variable, starts the server, and sends an `OPTIONS` request with an `Origin` header. With `ALLOWED_ORIGINS` set, an allowed origin gets `Access-Control-Allow-Origin` echoed in the response, and any other origin gets no such header.

Two requests cover both cases. One uses her own site as the `Origin` and should come back with the header. The other uses an origin she did not allow and should come back without it.